# Questions and answers: configuration and integrations in Claude Code 2.1.0 to 2.1.3

These answers concern Claude Code, Anthropic's agentic coding tool, in its early 2.1 releases.

**Can a VS Code user pick where a permission setting is saved?**
Yes, from version 2.1.3. The VS Code extension added a clickable destination selector to permission requests. The user chooses among this project, all projects, shared with team, and session only.

**Where should a Windows administrator keep the managed settings file?**
It belongs at `C:\Program Files\ClaudeCode\managed-settings.json`. Claude Code 2.1.2 deprecated the earlier path, `C:\ProgramData\ClaudeCode\managed-settings.json`, and said that administrators should migrate.

**Does Claude Code recognize a winget installation?**
Version 2.1.2 added support for installations through Windows Package Manager, known as winget. The support included automatic detection and update instructions. The install command is:

```powershell
winget install Anthropic.ClaudeCode
```

**Must an MCP server reconnect before its new tools show up?**
No reconnection is required when the server uses `list_changed` notifications. MCP servers make tools, prompts and resources available to Claude Code, and version 2.1.0 added support for these notifications so that a server can update what it offers dynamically.

**Does that notification cover only tools?**
It covers all three kinds of item. A server can use `list_changed` to update its available tools, its prompts and its resources.